Artifacts and shared links from chats that used Personal Finance accounts can carry bank data. Claude asks before it publishes an artifact from such a chat, and the artifact stays until the user deletes it, even if the chat is deleted. A shared chat link shows the user's messages and Claude's replies, including any account figures, and it can also show a chart or artifact that Claude made. Personal Finance, which links financial accounts to Claude, is in beta on Pro, Max, and Ultra plans in the US only.